The LogMeIn Resolve connector, listed in the Claude marketplace on claude.com, brings a user's Resolve environment into Claude. Resolve is an endpoint management and remote monitoring platform for IT teams and managed service providers. With the connector, a user can ask about the device fleet in plain language and act on the answer in the same place. A LogMeIn Resolve account is required.